# Decision guide: offering custom model IDs in Claude Code

Several Claude Code mechanisms deal with model IDs that aren't built in. Choose by what you need.

**Your LLM gateway already lists its models.** Set `CLAUDE_CODE_ENABLE_GATEWAY_MODEL_DISCOVERY=1`. Claude Code can then fill the `/model` picker from the gateway's `/v1/models` endpoint. A manual entry is needed only if discovery is disabled or doesn't return the model you want.

**You want one extra ID, perhaps to test a model that Claude Code doesn't list by default.** Set the `ANTHROPIC_CUSTOM_MODEL_OPTION` environment variable. It adds a single entry and leaves the built-in aliases in place. Labeling it is optional: `ANTHROPIC_CUSTOM_MODEL_OPTION_NAME` supplies the name, which otherwise falls back to the model's name for a recognized ID and to the ID itself for an unrecognized one. `ANTHROPIC_CUSTOM_MODEL_OPTION_DESCRIPTION` supplies the description, which otherwise is `Custom model (<model-id>)`.

**You want several models, in your own order and under your own labels.** Use the `modelPicker` setting, since the environment variable covers only one entry. If you use both, the picker shows the built-in entries first, then the custom entry, then any `modelPicker` rows you append.

**Your ID is a gateway's or provider's name for a model Claude Code knows, and the assumed context window is wrong.** Here the goal is to give Claude Code the real window. Add a `modelOverrides` entry with the Anthropic model ID on the left and your ID on the right, such as `"claude-opus-4-8": "my-gateway-opus"`. The alternative is a `modelPicker` row for your ID whose `behavesAs` is set to that model.